**One report, many requests**

A budget analyst named Tomás asks for a single cost report covering his whole tenant. His script fetches the first batch of rows, follows on to the next batches as fast as it can, and fails partway through with a 429 error. He is puzzled, because he thinks of the report as one query.

Tomás is calling the Analytics API in Claude for Government with a tenant usage key, a beta key that reads usage and estimated cost across the tenant's organizations. With these keys, each page of results takes one request against the limit of six requests per minute, and a request over the rate limit returns a 429 error. A report that spans eight pages therefore takes eight requests and can't finish within one minute.

His loop should space out its page fetches to stay at six per minute or fewer, counting requests from the tenant's other usage keys too.